**Just finished deploying my first Claude Enterprise MCP tunnel. I was going to paste the connector URL into a browser tab to see whether it's alive. Good enough?**

A browser won't give you a valid test, and neither will `curl`. Claude is the only caller that can send requests to a tunnel domain, the address that each tunnel gets, such as `abc123.tunnel.anthropic.com`. The check therefore has to come from Claude itself. Have an Owner (a member with the Owner or Primary Owner role) add the connector in claude.ai under **Organization settings > Connectors**, then test a tool call from Claude. That request passes through the tunnel client and the proxy in your network before it reaches your private Model Context Protocol (MCP) server.